**Pilots as a launchpad for AI upskilling**

Anthropic's Enterprise AI Transformation Guide for Life Sciences advises organizations to "turn pilots into a launchpad for AI upskilling." The reasoning given is that scaling a success requires deep AI capability in every role. The guide describes that range of roles as running from the C-suite down to bench scientists, so executives and laboratory researchers are both covered. The advice appears in Step 3, "Scale impact."